# How to connect Claude Code to Google Cloud with the login wizard

These steps apply to Claude Models on Google Cloud (Google managed), the service in which Google operates the Claude models as part of Agent Platform, formerly Vertex AI. They assume that the project already has the Agent Platform API turned on and Claude models enabled, and that you hold a role that can call Claude and have signed in with Application Default Credentials.

1. Start Claude Code:

```bash
claude
```

2. At the login prompt, pick **3rd-party platform** and then **Google Vertex AI**. The prompt still uses the older name for Agent Platform, so this is the right choice. If Claude Code is already signed in, type `/login` to bring up the same menu.

3. The wizard asks how you authenticate to Google Cloud. Choose Application Default Credentials from `gcloud`. These are the Google Cloud credentials that Claude Code presents when it calls Claude.

4. Enter your Google Cloud project ID and the region `global`.

5. The wizard checks which Claude models the project can invoke and offers to pin them. It writes the result to your user settings file, so you have no environment variables to export.

6. Send a message. A reply means that Claude Code is reaching Claude through Google Cloud.

A reply doesn't tell you which project served it, so run `/status` next. The API provider line should read Google Vertex AI. The GCP project line shows the project ID, the Default region line shows the region, and the Model line shows the resolved model. Compare the project ID with the project that was prepared for Claude.